**Q: How do I show that participants actually took the drug or used the device? I'm new to the NIH-FDA clinical trial protocol template.**

Look at Section 6.4, "Study Intervention Compliance." It asks you to define how adherence to the protocol, such as administration of the study intervention or use of a device, will be assessed and, if applicable, verified. Plasma assays, electronic monitoring devices and daily diaries are the template's examples. You should also discuss which documents are mandatory to complete, such as a participant drug log, and which underlying documents or records will be used to calculate study intervention compliance. Anthropic's anthropics/healthcare GitHub repository includes this template as an asset of its clinical-trial-protocol skill.